For a developer connecting Claude to tools, one run of Claude Academy lessons goes from tool functions and JSON Schema for tools to handling tool use responses, running the functions and sending tool results. It continues with multi-turn conversations with tools and adding multiple tools. Batch tool use, structured data with tools, flexible tool extraction and the text editor tool round out the run. All of these lessons are in the "Tool use" part of "Claude with Amazon Bedrock".